Two moments worry a doctoral student who reviews her labmates' drafts: when someone announces a finding, and when an argument ends suspiciously fast. She wants to know which checks belong at each point.

The verifier patterns file (`verifier_patterns.md`) in Anthropic's math-olympiad plugin, from the claude-plugins-official repository, gives the verifier a direct instruction: "Run #18 and #19 after any positive finding. Run #40 on any proof that feels too short."

Pattern 18, tautological reduction, substitutes a reduction chain's own proven identities into the estimate that supposedly remains, to see whether the chain went in a circle. Pattern 19, derived obstruction vs base obstruction, computes a disputed property on the original object before any reduction. Pattern 40, "One-line-proof-too-clean", extracts the key step as a fully general lemma and tries a 2×2 counterexample. She applies the first two after each positive finding and the third to the short proofs.